**Q: The Claude Code Migration Kit's dependency-map script found 0 edges in my multi-file project. That just means the files are independent, right?**

A: Don't assume so; check `--root` first. In Step 1 of the kit's Run 1 (toml 0.10.2, Python to TypeScript, 2026-06-10), the depmap script, which builds the dependency map, was given a `--root` pointing at the package directory instead of the repo root. It silently produced 0 edges. The run notes describe the result as "a wrong map that looks like a clean map." The kit was fixed because of this, and the script now warns when it finds 0 edges across multiple files.